**Doesn't auto mode review every shell command by default?**

*I assumed Claude Code's auto mode sends all shell commands to its classifier, whatever my allow rules say. A colleague disagrees. Who's right?*

Your colleague. With `autoMode.classifyAllShell` at its default, `false`, auto mode switches off just some allow rules that could run arbitrary code. Those include tool-wide rules like `Bash(*)` and interpreter or shell-wrapper prefixes like `Bash(python *)`.

Other shell allow rules stay on, for example `Bash(git push *)`, and a command matching one of them can skip the classifier. The risk is a destructive argument that the rule's prefix never anticipated running with no review. Setting `classifyAllShell` to `true` (Claude Code v2.1.193 or later) turns shell allow rules off while the classifier reviews commands, though the key works differently in a Code Mode session.